**Q: How do I invoke policy-redraft in the regulatory-legal plugin? Does it take arguments?**

Yes, it takes one. In Anthropic's anthropics/claude-for-legal repository, the regulatory-legal plugin's `/policy-redraft` skill declares this argument hint:

```
argument-hint: "[GAP-ID or gap description]"
```

You can pass either the ID of a gap recorded in the plugin's gap tracker or a description of the gap in your own words. The skill's description also lists when it should be used: when the user says "redraft the policy", "draft the policy fix" or "mark up the policy", or when gap-surfacer, the part of the plugin that finds gaps, hands off a gap for drafting.